**Worked example: a revenue breakdown under the `edgartools-sec-data` skill**

Suppose an analyst agent in the Research Desk workshop (anthropics/cwc-workshops) is asked how a company's revenue changed and where the change came from. The agent has set its SEC identity and holds the company's 10-K in the variable `filing`.

It begins with the XBRL financial statements, which the `edgartools` package returns as pandas-friendly tabular objects:

```python
tenk = filing.obj()
financials = tenk.financials

income = financials.income_statement()
balance = financials.balance_sheet()
cashflow = financials.cashflow_statement()
```

`company.get_financials()` is another route when the latest annual figures are wanted. A statement usually includes the prior period's column, so the agent takes last year's revenue from there and does not fetch a second filing.

The consolidated total cannot show concentration or regional shifts. Those appear in the segment note, which belongs to the financial-statement notes (ASC 280) rather than the primary statements. The agent searches the filing's text and prints 3,000 characters from the first marker it finds:

```python
text = filing.text()
for marker in ["Segment Information", "revenue by geographic", "Disaggregation of Revenue"]:
    idx = text.find(marker)
    if idx != -1:
        print(text[idx : idx + 3000])   # the note's tables follow the heading
        break
```

In the write-up, segment and geography revenue sit beside the consolidated figure. Any region or segment that moved more than about 20% year over year is called out, as is any customer-concentration disclosure, usually phrased "one customer accounted for X% of revenue".

Statement values are typically raw USD, so the agent converts them with `value / 1e6` and labels them as millions. Every number names its filing by form, fiscal period and filing date. Where XBRL leaves a figure missing or ambiguous, the agent says so and does not estimate.